`drawWebView` is a Zoom Apps SDK Layers API method that embeds the app's webview as an interactive overlay. It is positioned with `x`, `y`, `width`, `height` and `zIndex`. There is a limit: each rendering context (opened with `runRenderingContext`) can hold only one webview. The Zoom plugin's immersive-mode guide shows it placed on top of everything else.

```javascript
await zoomSdk.drawWebView({
  x: 400, y: 600,
  width: 480, height: 100,
  zIndex: 2  // On top of everything
});
```